A data engineer loads Claude skill events into a warehouse and labels one column "current version". The numbers confuse her analysts, because rows for deleted skills and scanned skills fill the same column.

The column comes from `skill_version` in the Compliance API activity feed (`GET /v1/compliance/activities`), and its meaning depends on the activity's `type`:

| `type` | What `skill_version` holds |
|---|---|
| `claude_skill_created` | The version that was created |
| `claude_skill_deleted` | The latest version when the skill was deleted |
| `claude_skill_replaced` | The version after the replacement |
| `claude_skill_security_scan_completed` | The version that was scanned |

She should store `type` beside the value and read the two together. The field is an optional, nullable string on these four activities, and `claude_skill_enabled` and `claude_skill_disabled` don't have it. Skills that work as plugins produce `claude_plugin_*` activities instead.